# Troubleshooting: worktree and pull request segments in a Claude Code status line

These entries cover status line scripts, which read session JSON from Claude Code on stdin and print the bar at the bottom of the interface.

**The worktree name is blank inside a worktree made with `git worktree add`.** The script probably reads `worktree.name`. The `worktree.*` fields exist only while the session is in a Claude Code worktree session. Read `workspace.git_worktree` instead, which is filled for any linked git worktree and absent in the main working tree.

**The worktree path shows, but the branch does not.** In a worktree session, `worktree.name`, the absolute `worktree.path` and `worktree.original_cwd` (the directory Claude was in before entering) are available. Hook-based worktrees omit `worktree.branch` and `worktree.original_branch`, the branch that was checked out before entering.

**The pull request number disappeared.** `pr.number` and `pr.url` mirror the PR badge in the footer and describe the current branch's open pull request. They are absent outside a git repository, until a pull request is found, and after it merges or closes.

**The number shows without a review status.** `pr.review_state` takes the values `approved`, `pending`, `changes_requested` or `draft`, and it can be missing even when `pr` is present.

**A GitLab merge request never appears.** Merge request data requires Claude Code v2.1.234 or later. From that version, a repository with a GitLab remote fills `pr` from the branch's open merge request, so `pr.number` is the merge request number and `pr.kind` is `mr`. GitHub pull requests have no `pr.kind`.

**A GitLab merge request is labeled `approved` unexpectedly.** For merge requests, `approved` means that GitLab reports it mergeable. A draft shows `draft`, and every other open state shows `pending`.